Where a user controls search in Claude Desktop on third-party (3P) depends on what performs the search. With the built-in web search configured, meaning that the app routes search calls to its built-in server and not to the provider, the control is that server's own row, listed at **Plugins > Your plugins > Show all** and beneath **Plugins** in the message box's **+** menu. With provider-run or gateway-run search, the control is the **Web search** row, shown as long as the administrator hasn't put the tool in `disabledBuiltinTools`.